Ninety-nine routes for MCP servers plus two for OAuth authorization servers add up to 101, which is too many for one MCP tunnel in Claude Enterprise. The damage isn't confined to the last route added. The tunnel client of that stack can't connect at all, and each of its routes goes down with it. The rule being broken is the limit on routes on a tunnel, which is 100 and counts authorization server routes like any other.